**I keep going back and forth on this one. I want Claude Code to audit our dependencies, and I can't tell whether that should be a skill or a subagent. How do people decide?**

Ask whether you need to see the intermediate steps. Anthropic's June 18, 2026 article "Steering Claude Code" named a dependency audit, along with deep search and log analysis, as side tasks suited to a subagent, because they would otherwise fill your main conversation with intermediate results you won't look at again. A subagent runs in its own context window and returns only its final message plus metadata. The article advised a skill for the opposite case: when you want the procedure to unfold in the main thread so that you can watch and steer each step.